**With CopilotKit on top of Claude Managed Agents, do replies arrive as one block at the end? And how do threads find their agent?**

Replies stream token by token, and the same component answers your second question. The CopilotKit quickstart uses the AG-UI adapter for Claude Managed Agents (beta), which has two jobs in that app. It maps each chat thread to a managed session, the running agent instance that holds the transcript and runs tools in a sandbox server-side. It also streams the agent's replies into the chat token by token.

You can see it working in the personal finance assistant at `managed-agents/copilot-kit-ag-ui` in the `anthropics/claude-quickstarts` GitHub repository, where CopilotKit renders the chat surface.